**Total beginner here. My Zoom Windows app asks for a "JWT" and I have no idea where that comes from. Help?**

A JWT (JSON Web Token) is the token that a Zoom Meeting SDK app uses to authenticate. According to the Windows authentication guide in the Zoom plugin, a partner-built Claude plugin in Anthropic's knowledge-work-plugins repository, you start at the Zoom Marketplace, https://marketplace.zoom.us/. Create or select an app by going to "Develop" → "Build App" → "Meeting SDK". Then open the "App Credentials" tab, which shows two values: the SDK Key, also called the Client ID, and the SDK Secret, also called the Client Secret. The last step is generating the token itself, either with the built-in JWT generator or by creating it manually.